Claude Code 2.1.329 introduced two hook warnings. The first appears in the trust dialog and says where a folder's hooks are declared. The second appears in the conversation itself, in Claude Desktop and other non-interactive hosts, and is shown when hooks defined in managed settings fail to load. Both were listed as additions in that release of Anthropic's agentic coding tool.